The cold-start-interview skill of the ai-governance-legal plugin, in the anthropics/claude-for-legal repository, advises users to connect a research tool before their first triage of an AI use case. With no research tool, the plugin flags every citation as unverified. With one connected, it verifies citations against a current database. In Cowork the connection is made under Settings → Connectors, while in Claude Code the user authorizes when a skill prompts.